Rockhopper MCP works on files enrolled in a Rockhopper workspace, and several of its tools deal with finding files and enrolling them. As shown in the Claude marketplace listing, these include `list_files`, `search_files`, `search_drive_files`, `list_unenrolled_files` and `enroll_file`. Enrolled files can come from Microsoft OneDrive, SharePoint or Google Drive, and an AI assistant can search them by name, comment text or version notes.